**Using an organization's own encryption keys with Unified Claude**

An organization that uses its own encryption keys can have them work with Unified Claude, provided that it is eligible and has already set up customer-managed encryption keys (CMEK). Those are the organizations that the change addresses. Anthropic's Claude changelog announced the support in one sentence: "Unified Claude now works with customer-managed encryption keys (CMEK)."